When a developer hovers over an item in an editor, that item's docs are all that appears. For this reason the Anthropic Rust SDK's CLAUDE.md wants every public item documented so that it can be read with no other context. A product term gets its name or a link the first time, so the text says "message batch" rather than "the batch". Ambiguous pronouns give way to the noun, separate cases get separate sentences, three or more conditions become bullets, and a rule states what fails and what the caller should do instead.